MCP client timeouts deserve attention on any Claude Managed Agents (beta) self-hosted worker that wraps an MCP server. If the client has none and a call to the wrapped server hangs, the call becomes an error tool result only when a backstop fires. A backstop here is a fallback limit that applies in the absence of your own timeout. With the Python SDK and the Go SDK, it fires after 325 seconds. With the TypeScript SDK, it fires after about a minute.